**The refreshed look for Claude's mobile apps**

The refreshed look for Claude's mobile apps is a design update that Anthropic announced in the Claude changelog. It is rolling out gradually, and Claude for iOS is the first app to receive it. According to the announcement, the update leaves a user's chats, projects, and plan the same as they were.